**Removing tools or whole MCP servers from a subagent (Claude Agent SDK)**

Sometimes a subagent should lose a few specific tools. You can drop a single tool by its name, drop everything from one MCP server with `mcp__server` or the equivalent `mcp__server__*` (where `server` is that server's name), or drop all MCP tools from any server with `mcp__*`. All three kinds of entry go in one place: the `disallowedTools` array of the agent's `AgentDefinition`. The Python SDK spells this field in camelCase too.

```python
from claude_agent_sdk import AgentDefinition

agent = AgentDefinition(
    description="Explores the codebase.",
    prompt="You research code and summarize findings.",
    disallowedTools=["mcp__*"],
)
```